A human-approval gate for agent-authored pull requests has to run both when the PR changes and when someone comments. One published workflow handles this with `pull_request_target` (types `opened, synchronize, reopened, ready_for_review`) and `issue_comment` (type `created`). Its permissions are `contents: read`, `pull-requests: write` and `statuses: write`. The job's condition lets an `issue_comment` event through only when the comment belongs to a pull request:

```yaml
if: github.event_name != 'issue_comment' || github.event.issue.pull_request
```

The job's single step is:

```yaml
- uses: anthropics/claude-code-action/agent-approval-check@main
```

This is the example workflow for Agent Approval Check.